**Can't I just loop over the same runner again?**

*Python, Claude API, streaming tool runner. After catching a `ValueError` from bad tool JSON, my plan is to read the conversation out of the runner's params or rerun the `for` loop. Which is better?*

Neither works. The Python runner from `client.beta.messages.tool_runner(...)` (beta) exposes no `params` read, so you cannot pull the conversation out of it. A consumed runner also cannot be iterated a second time.

The recovery has to be prepared in advance. While you iterate, keep your own copy of the message history: append each assistant turn from `stream.get_final_message()`, and for turns that continue (`stop_reason` of `tool_use` or `pause_turn`) append `runner.generate_tool_call_response()` when it is not `None`. When the `ValueError` arrives, create a new runner and give it that mirrored history as its starting point.